**Q: Hi all, I'm resuming a Resumable Messages turn and getting a 400 with `resumption_token_unusable`. I copied the token exactly. Is there any way to rescue it?**

Only in one of the three cases. In Resumable Messages (beta, Claude Platform), this code means that the token expired, that the request is outside the token's scope, or that the API can't use the token.

If scope is the cause, send the request again from inside the token's scope. For either of the other causes, continue without a token. Your choices then are to retry an earlier resuming request whose token hasn't expired, start the turn again, or ask Claude to continue with a new `user` message.